**Decision guide: primary, secondary or exploratory?**

The clinical-trial-protocol skill in Anthropic's anthropics/healthcare GitHub repository ships an NIH/FDA protocol template (FDA-Clinical-Protocol-Template.md) that sorts endpoints, the measurements used to assess an intervention's effect, into primary, secondary and exploratory tiers. These questions apply its guidance to a candidate endpoint.

**Does it qualify as primary?** If the trial is designed to establish efficacy, the template says a primary endpoint should either measure a clinically meaningful therapeutic effect or have demonstrated ability to predict clinical benefit.

**Is there already a primary endpoint?** The template advises that there should generally be just one, giving a clinically relevant, valid and reliable measure of the primary objective. A further primary endpoint may require adjusting the sample size calculations and the p-value threshold. That is not always the case, however: many medical device trials have primary endpoints for both safety and effectiveness.

**Is the secondary list growing long?** The template recommends keeping it short. As the number of endpoints increases, the chance of demonstrating an effect on any secondary endpoint after appropriate correction for multiplicity becomes increasingly small.

**Is the event important but rare?** A clinically important event expected to occur too infrequently to show a treatment effect can be an exploratory endpoint. So can an endpoint that is thought less likely to show an effect for other reasons but is included to explore new hypotheses. Exploratory endpoints should be specified in the protocol, and the tertiary/exploratory objectives behind them serve to explain or support findings of primary analyses and to suggest hypotheses for later research.

**Is it in the alpha conserving plan?** The template settles the case of an omitted endpoint in one sentence: "Endpoints that are not listed in an alpha conserving plan will be considered exploratory."